Diego, a database engineer, wants an AI agent to open a transaction in one step and commit it several steps later. He has spent an afternoon hunting for the special message type or reserved field that would carry the transaction's identifier between steps.

No such field exists. In the Model Context Protocol (MCP), specification version 2026-07-28, the protocol has no concept of a state handle, which is an identifier that a server gives out so later tool calls can refer to stored state. On the wire, a handle is an ordinary string in a tool result and an ordinary argument to subsequent tool calls. The specification's advice about handles is non-normative guidance for tool design, and it adds nothing to the protocol itself.

Diego therefore returns the transaction identifier as a plain string from his tool that begins the transaction. He declares a matching string argument in the `inputSchema` of his commit tool.